JAKALA's hybrid agent model pairs Claude-based agents, which analyze data and propose actions, with human teams that review, approve, and execute. Anthropic's case study on JAKALA reports two results for client accounts run this way. Campaign-optimization cycles fell from 5–7 working days to under 24 hours. Client satisfaction scores on hybrid-managed accounts rose 35–40%, a figure measured through structured client feedback cycles. Both numbers apply to accounts on the hybrid model.